Microphone and speaker volume arrive together as two `unsigned int` values in the Zoom Video SDK for Linux, through `onMicSpeakerVolumeChanged`. Other device events use `onAudioDeviceStatusChanged`, `onTestMicStatusChanged`, `onSelectedAudioDeviceChanged()` and `onCameraListChanged()`. Network events use `onUserVideoNetworkStatusChanged`, `onProxyDetectComplete()`, `onProxySettingNotification` (given a proxy setting handler) and `onSSLCertVerifiedFailNotification` (given certificate info). The Zoom plugin's Linux API reference in anthropics/knowledge-work-plugins puts all nine on the callback interface `IZoomVideoSDKDelegate`.

```cpp
virtual void onMicSpeakerVolumeChanged(unsigned int micVolume,
                                      unsigned int speakerVolume) = 0;
virtual void onProxySettingNotification(IZoomVideoSDKProxySettingHandler* handler) = 0;
virtual void onSSLCertVerifiedFailNotification(IZoomVideoSDKSSLCertificateInfo* info) = 0;
```